Conservative review instructions such as "only report high-severity issues," "be conservative," or "don't nitpick" can have a stronger effect on Claude Opus 4.8 than on earlier models, because it might follow them more faithfully. The model might examine the code just as thoroughly and identify the bugs, then leave out findings it determines to be below the stated bar. Lower-severity bugs are the most affected. In evaluation, precision typically goes up, while measured recall can go down even though underlying bug-finding ability has improved.